An online store's support staff use Claude in chat on their phones and want it to look up customer orders. The store's developers want Claude Code to see the same orders, and they already have a command line tool (CLI) for the order system. Two groups need the system, and one of them works in chat in the Claude app, so despite the existing CLI the store should build a remote MCP (Model Context Protocol) server.